"Must disclose X in Y format at Z point in the flow" is specific enough to be a requirement; "Enhanced disclosure requirements" is not. Claude is held to that standard when it breaks a regulatory change into its separate new or changed requirements. Each one gets a table row with a number, what it requires, its effective date and its citation. Building this table is Step 1 in the workflow of policy-diff, the skill in Anthropic's regulatory-legal plugin (claude-for-legal) that compares a changed regulation with indexed policies.